One fix for failing model calls in self-hosted Claude Managed Agents comes with a cost to your agents. It applies after an upgrade from 0.16.0 or earlier, when the `anthropic-messages` model gateway doesn't accept web tools. Once the fix is in place, the server turns down agents that name a web tool and keep it enabled, while the remaining agents silently go without the tools. The fix itself is to delete all `web_tools` settings, not just some of them.